**Q: If the Zoom plugin's sample webhook endpoint gets an event it doesn't recognize, it sends back an error status, doesn't it?**

No, it still answers 200. The handler in the partner-built Zoom plugin's meeting-lifecycle example is an Express.js endpoint that reads `event` and `payload` from `req.body` and switches on the event name. Unrecognized events reach a default case that only logs them. Shortened to one case, it looks like this:

```javascript
app.post('/webhook', express.json(), (req, res) => {
  const { event, payload } = req.body;

  switch (event) {
    case 'meeting.started':
      console.log(`Meeting started: ${payload.object.topic}`);
      break;

    default:
      console.log(`Unhandled event: ${event}`);
  }

  // Respond with 200 to acknowledge receipt
  res.status(200).send();
});
```

The `res.status(200).send()` call comes after the switch, so it acknowledges receipt for handled and unhandled events alike.